**Message threads and the Message Batches API under Resumable Messages**

Resumable Messages (beta, header `resumption-2026-10-08`) applies special-case rules to message threads and to the Message Batches API. Threads have their own errors, whose codes begin with `thread_`. On a thread, a continue request from a paused response that has no resumption token and empty `messages` returns a 400 error with the code `resumption_token_required`. The fix is to send the token or, if there is none, to continue without one. Requests sent through the Message Batches API are likewise subject to rules of their own.